**How to have Claude assemble a slide deck from JSON data and photos (Python SDK)**

Suppose an events team holds survey answers in JSON and venue photos in JPEG and WebP, and wants a presentation. The Claude API's code execution tool, a server-side sandbox in which Claude runs code, suits this job.

**1. Check the inputs.** Supported upload types are data files (CSV, Excel `.xlsx`/`.xls`, JSON, XML), images (JPEG, PNG, GIF, WebP) and text files (`.txt`, `.md`, `.py`, `.js` and similar). The team's files all qualify.

**2. Declare the tool.** It takes no input schema; a `type` and a `name` in the `tools` array are enough.

```python
tools = [{"type": "code_execution_20260120", "name": "code_execution"}]

response = client.messages.create(
    model="claude-opus-5-6",
    max_tokens=16000,
    messages=messages,
    tools=tools,
)
```

Here `client` is the Python SDK client and `messages` is the conversation, including the request for the deck.

**3. Skip separate shell and editor definitions.** That one entry automatically provides `bash_code_execution`, which runs shell commands, and `text_editor_code_execution`, which creates, views and edits files. With the pair, a build script can be written and then run.

**4. Ask for output that the installed libraries cover.** For file processing, the container ships with python-pptx and python-docx for presentations and documents, openpyxl and xlsxwriter for Excel workbooks, pypdf and pdfplumber for PDFs, and pillow for images. This task needs python-pptx for the slides and pillow to resize the photos.

**5. Save the result safely.** Before writing a downloaded file to disk, sanitize its name with `os.path.basename()` to prevent path traversal, and write it to a dedicated output directory.